**Decision guide: keep, iterate or upgrade your Claude model**

Claude Academy's Introduction to Evals course ties the upgrade decision to eval results measured against an accuracy floor, the score you require before using a model.

**You have only one run.** Decide nothing yet. The same model can give different answers to the same case on different runs, so each setup needs two or more runs before its score is trustworthy.

**The score is below the floor and you haven't read the failures.** Read them. The number tells you that too many cases were wrong, and it can't tell you whether the prompt or the model caused that.

**The score is below the floor and prompt edits still move it.** Stay on the current model, change the prompt again and rerun.

**The score has stalled below the floor.** When further prompt changes no longer move it, the model is missing a capability. This is the case that calls for a bigger model.

**Every candidate clears the floor.** Compare cost per completed task. Take the run cost, which is the price of one model's pass through all the cases, and divide it by the count of correct answers.

The course's demo for the fictional consultancy Meridian, recorded in August 2026, ended on that last branch. After a prompt fix, three models each scored 100% on 50 cases. At August 2026 standard prices, a completed task cost $0.0061 on Claude Opus 5, $0.0025 on Claude Sonnet 5 and $0.0009 on Claude Haiku 4.5, which made Haiku 4.5 the cheapest. Results will differ on newer models.